A junior associate dislikes a vendor's clause and is tempted to delete it and paste in the company's template wording. His supervisor asks how the other side will take that.

The saas-msa-review skill in the commercial-legal plugin of Anthropic's claude-for-legal repository tells Claude to edit at the smallest possible granularity, because a redline (the marked-up draft sent to the counterparty) "is a negotiation artifact, not a rewrite." In the skill's account, wholesale clause replacement signals "we threw out your drafting." It is aggressive, it forces the counterparty to re-read the whole clause, and it discards the parts of their drafting that were fine. Surgical redlines strike a word, insert a phrase or restructure a subclause. They signal "we have specific asks" and are faster to read, understand and accept. Claude's default is therefore the smallest edit that achieves the team's playbook position, going smaller when in doubt.